Priya cloned a logistics team's repository whose `.mcp.json` file, the project file that defines MCP servers, includes a server called `filesystem`. She never wants Claude Code to connect it, and she would rather say so once in a file than deal with a question at startup.

The Claude Code setting `disabledMcpjsonServers` does this. It rejects particular servers from a project's `.mcp.json`, and once a server is listed in any settings file that the session loads, the session skips it without asking her. The value is an array of strings, each spelled exactly as the server's name in `.mcp.json`:

```json
{
  "disabledMcpjsonServers": ["filesystem"]
}
```

Priya can place it in user settings (`~/.claude/settings.json`), project settings (`.claude/settings.json`) or local settings (`.claude/settings.local.json`), and her organization could also deploy it in managed settings. By default the key is unset.